**Worked example: checking a market report and its AI diligence statement**

Priya used Claude to summarize six press releases for an internal market report. She now needs to review the output and write an AI diligence statement, a transparent account of what the AI did, what she did, and how she verified the result.

**Setting the level of scrutiny.** AI is capable but limited, so Priya weighs what she asked for, what the stakes are, and how verifiable the output is. The report will guide a planning meeting, and every summary can be compared with a document she holds. She chooses a close review.

**Checking the output.** Because the task is document-based, she asks Claude for direct quotations from the press releases in place of paraphrase. She asks for the source of each claim and checks it. For the report's main finding, she words her question several different ways and compares the answers for consistency.

**Producing versions for two audiences.** The report has an accompanying executive summary slide deck. Priya asks Claude for a full statement of 2-3 paragraphs with specifics about her review process, which goes in the internal report, and a shorter one of 2-3 sentences with the essentials, which goes in the deck.

**Verifying the statement.** Priya then does the final step, one that is easy to skip. A diligence statement is itself a claim about how the work was done, so she reads each line against what happened. For the phrase "cross-referenced with primary sources," she confirms that she compared every summary with its press release. For "verified all citations," she finds one citation she has not yet opened and checks it before keeping the wording.